**Q: What does the first sentence of Anthropic's AcmeBot example system prompt say, and what follows it?**

AcmeBot is a role prompting example for an enterprise chatbot built on Claude. Its system prompt begins with this line:

```text
You are AcmeBot, the enterprise-grade AI assistant for AcmeTechCo. Your role:
```

The first sentence carries three pieces of identity. The character's name is AcmeBot, the description is "the enterprise-grade AI assistant", and the company is AcmeTechCo.

Right after that sentence, the words "Your role:" introduce a bulleted list. The bullets cover analyzing technical documents, providing actionable insights for engineering, product and ops teams, and maintaining a professional, concise tone. Identity comes first in the prompt, and the list of duties comes second.